# Three listing calls compared: resources, files and environments

"What is there?" has three different answers in Claude Managed Agents, and the Anthropic Go SDK offers a separate beta call for each.

| Question | Call |
|---|---|
| What is attached to this session? | `client.Beta.Sessions.Resources.List` |
| Which files belong to this session? | `client.Beta.Files.ListAutoPaging` |
| Which environments exist? | `client.Beta.Environments.List` |

Session resources are the items attached to a session, such as an uploaded file. The list call returns them in a `Data` slice, and every entry carries an `ID` and a `Type`:

```go
listed, err := client.Beta.Sessions.Resources.List(ctx, session.ID, anthropic.BetaSessionResourceListParams{})
if err != nil {
    panic(err)
}
for _, entry := range listed.Data {
    fmt.Println(entry.ID, entry.Type)
}
```

Session files are read through an auto-paginating iterator. The session ID goes into `ScopeID`, and the Managed Agents beta is passed in `Betas`. The loop advances with `Next()`, reads with `Current()`, and is followed by a check of `Err()`:

```go
files := client.Beta.Files.ListAutoPaging(ctx, anthropic.BetaFileListParams{
    ScopeID: anthropic.String(session.ID),
    Betas:   []anthropic.AnthropicBeta{anthropic.AnthropicBetaManagedAgents2026_04_01},
})
for files.Next() {
    f := files.Current()
    fmt.Printf("%s %q\n", f.ID, f.Filename)
}
if err := files.Err(); err != nil {
    panic(err)
}
```

This listing can lag. After a session goes idle, its output files may need a few seconds to show up, so a missing file calls for another attempt at the listing.

Environments, which sessions reference by ID, are listed with `client.Beta.Environments.List(ctx, anthropic.BetaEnvironmentListParams{})`. A program that already holds an environment ID can fetch that one directly with `client.Beta.Environments.Get(ctx, environment.ID, anthropic.BetaEnvironmentGetParams{})`.